Omar triages issues for an open-source library, with Claude Code connected to GitHub through an MCP server. He'd like the lookup tools approved in one line, and he is tempted to write a pattern that covers all his servers at once.

In Claude Code's `permissions.allow` array, an MCP rule takes the form `mcp__<server>__` followed by a tool name. The wildcard `*` is permitted only in that tool-name part, never in the server name. A pattern for the GitHub server's tools that begin with `get_` is valid:

```json
{
  "permissions": {
    "allow": ["mcp__github__get_*"]
  }
}
```

A star where `github` stands is not permitted in an allow rule. To pre-approve tools on a second server, Omar adds another entry that spells out that server's name in full.